# How to set tool permissions on a managed MCP server

In Claude Desktop on 3P, a managed MCP server is a connector that you deploy to users as an administrator. Its entry can include a `toolPolicy`, which gives each tool the rule `allow`, `ask`, or `blocked`. Setting these rules is optional. Two features spare you from typing tool names by hand.

## In the in-app configuration window

With Claude Desktop 19.28495.1 or later, click **Test this connection** on a remote server. The tools come back sorted into **Read-only tools**, **Write/delete tools**, and **Other tools**, according to how the server itself marks them. Pick **allow**, **ask**, or **blocked** beside a group, and the window writes one `toolPolicy` row for every tool that the server lists at that moment.

## In the Enterprise Admin Console

This route needs Claude Desktop 20.10192.0 or later.

1. Save the server's entry in the console and restart Claude Desktop. Sign in to the server if it needs a sign-in.
2. Open the server's page under **Plugins** in Claude Desktop and click **Copy tools**.
3. Back in the console, open the entry on the **Connectors** page under **Desktop 3P**, and paste into the box under **Tool permissions**.
4. Choose a rule per tool or per group, then click **Save changes**.

The pasted list is a snapshot, so repeat the copy whenever the server's tools change.

## When a block takes effect

Claude Desktop 20.24353.0 or later asks the user to restart after you set a tool to `blocked`, but Claude can't use that tool even before the restart happens. A server that you removed is likewise unusable before the restart, with two exceptions: it replaces web search or Web Fetch, or it was your last server and you changed another setting at the same time.